**Go 1.25 and the Anthropic Go SDK for API version `2026-10-21`**

Go 1.25 or later is a build requirement of the Anthropic Go SDK release that sends requests on Claude API version `2026-10-21`. That release also drops two identifiers, `vertex.DefaultVersion` and `bedrock.DefaultVersion`. A migration from API version `2023-06-01` therefore includes raising the toolchain where it is older and taking any use of those two names out of the code.